App lifecycle interruption is one of the failure domains identified by the Zoom plugin's Meeting SDK iOS lifecycle guide, found in anthropics/knowledge-work-plugins. The guide gives three kinds of interruption that can cause failures in a Zoom Meeting SDK iOS app: phone calls, audio route changes and backgrounding. Its six-step core sequence also includes a step, the fifth, for background/foreground transitions and interruption recovery.